**Q: Is it true that Anthropic's clinical-trial-protocol skill cites 21 CFR Part 812 in every protocol's regulatory references?**

Not in every one. Step 4 of the skill, in the anthropics/healthcare repository, lists 21 CFR Part 312 for drugs or 21 CFR Part 812 for devices, so the choice follows the intervention type. The other listed regulatory references are 21 CFR Part 50 (Protection of Human Subjects), 21 CFR Part 56 (Institutional Review Boards), ICH E6(R2) Guideline for Good Clinical Practice dated November 2016, and the WMA Declaration of Helsinki from 2013. Beyond those, the skill leaves room for additional FDA/EMA guidance relevant to the intervention or indication. The category's target is 5-10 references.